The Carbon Arc MCP Server, a Claude marketplace plugin that Carbon Arc describes as a data infrastructure layer, counts two kinds of analysis among its core functions. One is analyzing trends across different time periods and geographic regions. The other is exploring relationships between entities and the data that is available.